**Reading the output of a privilege log review: an annotated reference**

The privilege-log-review skill in Anthropic's claude-for-legal litigation-legal plugin delivers its results in a fixed template.

**Header.** The applicable rule (FRCP 26(b)(5)(A), a state rule, a local rule or a standing order) appears with pinpoint cites and the marker `[UNCERTAIN — verify currency]`. Counts follow for entries reviewed and for each state: confidently privileged (✅), kept and flagged (✅ + ⚠️), and recommended for removal (❌).

**Flagged entries.** This table holds the calls that the attorney decides:

```markdown
| Entry | Bates | Issue | Evidence for priv | Evidence against | Question |
```

Its columns reflect what every ⚠️ flag must record: the specific open question and the evidence cutting each way, so that the attorney can rule on it without re-reading the document cold.

**Recommended removals.** A second table lists Entry, Bates and Reason under the note "Recorded, not executed."

**Privileged entries and patterns.** The ✅ entries appear as a count, with the list available on request. Pattern observations cover repeating issues, over-designation and description problems.

**Markers.** Three bracketed markers show what still needs checking:

- `[VERIFY: factual assertion about document/custodian/date]`
- `[UNCERTAIN: close privilege call / waiver scope / doctrine question]`
- `[CITE NEEDED: rule, local variant, or authority supporting a call]`

**Closing notices.** The template states, "Attorney must review all ⚠️ and ❌ before any action." It also warns about the review document itself. Because the review reads privilege-candidate entries and documents, the output takes on the same status. It belongs with privileged materials, should be marked appropriately, and should not circulate outside the privilege circle. The warning ends, "Distributing it can itself waive protection."